**A final-answer tool for Claude agents**

A final-answer tool is a tool that an agent built on the Claude API calls to submit its result. The tool's schema is the output format, so the model delivers its answer by filling in that schema. Among the ways to specify an output shape (the form a response must take) for an agent, this is the tightest. A tight shape means fewer output tokens to wait for.